Tool use lost its beta status on May 30, 2024. From that day, requests that used the feature needed no beta header, the extra request header that opts a call into a beta feature. The change was not limited to Anthropic's own Claude API: Amazon Bedrock and Vertex AI were included as well. Later in the year, on November 20, 2024, Anthropic also added support for tool use in the Console Workbench.